An engineer on a museum audio-guide app wants a "pick up where you left off" list of a visitor's earlier chats. The app has Claude's Messages API hold each chat between turns, and a search for "thread" turns up endpoints, so she starts wiring them in.

Those endpoints belong to something else. Session threads live inside a Managed Agents session and have their own endpoints. Message threads, the beta feature the app uses (the `thread` field on `POST /v1/messages`, header `message-threads-2026-08-12`), exist only on the Messages API, and no API lists, reads or deletes one. A message thread also expires 5 minutes after its last request.

The history list has to come from the app's own stored messages. To resume an old chat, the app sends that full conversation in a new request with `"thread": {"type": "create"}`.